Over six years, a veterinary clinic's blog has collected four articles on puppy vaccinations. Daniel, the practice manager, suspects that they compete with one another in Google, since a different article seems to appear each time he searches. The skill gsc-page-query-overlap is designed to look into suspicions of this kind. It is included in Google Search Console – Automations.app, a plugin with 12 read-only skills in the Claude marketplace on claude.com. The skill works from Search Console query-by-page evidence, which relates search queries to the pages shown for them. With that evidence it investigates possible keyword cannibalization (a site's own pages competing for one query), URL swaps, or unhelpful duplicate landing pages. The listing says "possible" cannibalization, so Daniel's hunch is something to examine against the data.